Two tools, `latest_articles` and `search_articles`, make up the tool list of a news connector in the Claude marketplace. That connector is NOS, found at claude.com/marketplace/plugins/nos. Its listing presents it as a way to view the latest news, and claims that answers to news questions asked in Claude draw on the best of nos.nl.